A staff engineer at a ticketing platform suspects that teammates turn down one kind of Claude Code suggestion more than others, but has only hallway anecdotes. The Claude Code Analytics API, part of the Admin API, supplies counts. Each record's `tool_actions` object lists four tools, `edit_tool` (Edit), `multi_edit_tool` (MultiEdit), `write_tool` (Write) and `notebook_edit_tool` (NotebookEdit), and gives each an `accepted` and a `rejected` number of proposals. The values are counts, so a percentage is computed by the caller, as in this Python loop over one record:

```python
for tool, counts in record["tool_actions"].items():
    proposals = counts["accepted"] + counts["rejected"]
    if proposals:
        print(tool, counts["rejected"] / proposals)
```

A record showing `edit_tool` with 45 accepted and 5 rejected yields a 10% rejection rate, while `write_tool` with 8 accepted and 1 rejected yields about 11%.